**I've signed in with the `ant` CLI. Can cURL reuse that sign-in for a structured outputs test against Claude?**

It can. `ant auth print-credentials --access-token` supplies the access token from your CLI sign-in, and you send it as a bearer token:

```bash
curl https://api.anthropic.com/v1/messages \
  -H "content-type: application/json" \
  -H "Authorization: Bearer $(ant auth print-credentials --access-token)" \
  -H "anthropic-version: 2026-10-21" \
  -d '{
    "model": "claude-opus-5-6",
    "max_tokens": 1024,
    "messages": [{"role": "user", "content": "Extract the name: John Smith wants a demo."}],
    "output_config": {
      "format": {
        "type": "json_schema",
        "schema": {
          "type": "object",
          "properties": {"name": {"type": "string"}},
          "required": ["name"],
          "additionalProperties": false
        }
      }
    }
  }'
```

Two alternatives exist. If you have a Developer API key, you can send it in place of the token. A workload, such as a CI job, uses a token from Workload Identity Federation instead of a CLI sign-in.